**Continuing an old conversation under a different login**

Omar consults for two companies and signs in to Claude Code differently for each. He returns to a session from last week, after changing how he is signed in, and gets a message that begins:

```
This session was started with <sign-in>, and this run would send its history using
```

Claude Code fills `<sign-in>` with the sign-in that the session originally used. The text compares that original sign-in with what the present run would use to send the session's history, meaning the earlier conversation. The Claude Code option that covers this message is the `--allow-account-switch` flag. Omar reads the whole message to see both sides of the comparison, then looks up `--allow-account-switch` in the Claude Code documentation before deciding whether to use it.